**Two kinds of entry in the `tools` list**

The `tools` list of an agent in Claude Managed Agents (beta) can hold a toolset entry and custom entries, and they are configured differently. Consider a field-reporting agent that searches the web and checks the weather, written with the Python SDK:

```python
agent = client.beta.agents.create(
    name="Field Reporter",
    model="claude-opus-5-6",
    tools=[
        {
            "type": "agent_toolset_20260401",
            "configs": [{"name": "bash", "enabled": False}],
        },
        {
            "type": "custom",
            "name": "get_weather",
            "description": "Get current weather for a location",
            "input_schema": {
                "type": "object",
                "properties": {
                    "location": {"type": "string", "description": "City name"},
                },
                "required": ["location"],
            },
        },
    ],
)
```

The first entry turns on the built-in tools and adjusts them through `configs`. Besides switching a tool off, `configs` can narrow the web tools while leaving them on: the `web_search` and `web_fetch` entries take domain lists, a cap on fetched content and a search location. Neither web tool is available on Amazon Bedrock.

The second entry describes a tool your application runs, using `"type": "custom"` with `name`, `description` and `input_schema`. Delete the first entry and the agent is left with `get_weather` alone and no built-in tools.

The code above passes each `configs` item as a plain dictionary. The SDKs type that item as a union with a member for every built-in tool, told apart by `type`. Where an SDK wants typed values and not dictionaries or hashes, the elements of `configs` (`Configs` in C# and Go) have the union as their type, so the `bash` setting is built from the member type for `bash`. Both styles serialize to the same JSON.